Between the $25 USD per run of Claude Haiku 5.5 alone (mean F1 0.577) and the $103 USD of Claude Sonnet 5.5 alone (0.760), Anthropic's internal defect-search benchmark recorded a middle tier. It cost $47 to $88 USD and scored 0.677 to 0.716, above the first baseline and below the second. Treat the upper baseline with care, since individual Claude Sonnet 5.5 runs fell anywhere from 0.669 to 0.788 for reasons not known. The middle tier consisted of Claude Managed Agents orchestrators delegating to Claude Haiku 5.5 subagents.